# The Westlaw Deep Research Skill in CoCounsel Legal

CoCounsel Legal is an external plugin in the anthropics/claude-for-legal GitHub repository. One of its files, `external_plugins/cocounsel-legal/skills/deep-research/SKILL.md`, defines a skill, meaning a written set of instructions for Claude. The skill is named `cocounsel-legal:deep-research`, carries version 0.1.0, and lists two allowed tools, `mcp` and `Bash`.

Its subject is Westlaw Deep Research. As the skill describes it, Deep Research searches Westlaw's database of caselaw, statutes, and administrative decisions and hands back a written research report that explains, analyzes, or synthesizes the relevant authority. The skill calls the process agentic and says that it mirrors the methodology of human researchers, applying Westlaw's proprietary tools to a systematic analysis of content on Westlaw and Practical Law.

Three kinds of prompt are meant to bring the skill into use. A user may specifically request legal research or Westlaw Deep Research, may ask for CoCounsel Legal support, or may pose a question whose answer requires explaining, analyzing, or synthesizing U.S. law. Once in use, the skill is written to carry out the full research cycle autonomously, in three stages: start, poll, report.

The questions it covers are those answerable from caselaw, statutes, regulations, administrative materials, secondary sources, Practical Law documents, and Current Awareness materials, including JD Supra. Four examples illustrate the range. The first is how courts have ruled on an issue, or what authority supports or challenges a position. The second is the elements or defenses of a claim, or the governing standard in a particular jurisdiction. The third is how a statute, regulation, or doctrine is being interpreted and applied, and the fourth is the arguments on both sides of an unsettled question.